**Q: Developers pay us for Claude API access through our gateway, and they write their own prompts. Whose organization do their requests show up under?**

Yours. Anthropic ties every Claude API request to the organization that makes the call, so when you resell API access, through a gateway for example, the developers' requests arrive under your organization. Those developers are your "end customers." The risk is that, without user profiles, a single developer's usage can lead to a restriction or a ban on your entire organization. With a user profile for each developer and that profile's ID sent on each request you make for them, Anthropic can tell their traffic apart, and a restriction or ban can apply to one profile instead.